# Gateway-only machines in Claude Code

Managed settings are the Claude Code settings that an administrator places on a machine. Two of them turn a machine into one that requires the Claude apps gateway sign-in, which Claude Code's messages call the Cloud gateway: `forceLoginMethod` set to `"gateway"`, and `forceLoginGatewayUrl`. Either one is enough. The exception is a user who selects a cloud provider through a variable such as `CLAUDE_CODE_USE_BEDROCK`, whose session does not need the gateway sign-in.

The policy shows itself in two ways. In the first, the session has no gateway sign-in, and model requests fail with this line:

```text
Not signed in to the Cloud gateway — run /login.
```

One way to reach this state is that the policy arrived on the machine and the user has not run `/login` since. Running `/login` and finishing the sign-in on the **Cloud gateway** screen resolves it.

In the second, Claude Code can exit at startup instead. Two conditions combine to produce this: the managed settings set `forceLoginMethod` or `forceLoginOrgUUID`, and the machine also has an API credential. The credentials that count are:

* an `ANTHROPIC_API_KEY` or `ANTHROPIC_AUTH_TOKEN` variable
* an `apiKeyHelper` setting
* an API key that an earlier Claude Console login saved

The startup message begins `Administrator policy requires a Cloud gateway sign-in on this machine`, and the way forward is to remove the credential.

A user who thinks the machine should not require the gateway at all takes the question to the administrator who manages it. The request to make is the removal of both `forceLoginMethod` and `forceLoginGatewayUrl` from the machine's managed settings.